**Troubleshooting: cut-off responses in the PHP tool runner**

**Symptom.** A loop built on the beta tool runner in the Claude PHP SDK, the helper that executes tools and tracks the conversation for you, returns a response that ends mid-answer.

**Diagnosis.** Compare `$message->stopReason` with `BetaStopReason::MAX_TOKENS->value`. A match means the output token limit was reached.

**Fix.** Read the current limit through `getParams()`, double it up to a ceiling you choose, and set it with `setMessagesParams()`. This example uses Claude Opus 5.6 and an existing tool, `$getWeather`.

```php
use Anthropic\Beta\Messages\BetaStopReason;

$runner = $client->beta->messages->toolRunner(
    maxTokens: 1024,
    messages: [
        ['role' => 'user', 'content' => 'Give a detailed weather report for every major US city.'],
    ],
    model: Model::CLAUDE_OPUS_5_6,
    tools: [$getWeather],
    maxIterations: 10,
);

$maxTokenCeiling = 8192;

foreach ($runner as $message) {
    if ($message->stopReason === BetaStopReason::MAX_TOKENS->value) {
        $current = $runner->getParams()['maxTokens'];
        if ($current >= $maxTokenCeiling) {
            break;
        }
        $doubled = min($current * 2, $maxTokenCeiling);
        $runner->setMessagesParams(['maxTokens' => $doubled]);
    }
}
```

**Why it works.** Either setter, `setMessagesParams()` or `pushMessages()`, tells the runner inside the loop to skip its automatic append and go on from your state. The truncated message is therefore discarded and the next iteration tries again with the bigger limit.

**Check the key's spelling.** Write `maxTokens`: parameter keys are camelCase, the same as the named parameters of `toolRunner()`.

**If you port this to C#.** The pattern does not carry over. The C# runner exits after every stop reason other than `tool_use`, `pause_turn`, or `compaction`, even when you changed its state, so a `max_tokens` stop ends that loop. In C#, change state only when the stop reason is `tool_use`.